**Q: As a designer, what would I find in a creative brief from the ad-manager skill, and where do the brand details come from?**

The sample brief in the ad-manager skill of Anthropic's Small Business plugin, written for a made-up company called Okonkwo Mechanical, has eight fields: Message, Format, Visual, Text on art, Secondary, Brand, Avoid and Deliverables. Two of its lines read:

```
Brand:        Okonkwo Mechanical logo bottom right. Navy and white.
Deliverables: Both sizes, PNG
```

For brand details, the skill tells Claude to confirm colors, logo and fonts against what the owner has actually used before. If none is on file, Claude is to ask once and note the answer rather than picking something itself.